Keiko is designing the settings screen of a Windows podcast-interview app. It needs three dropdowns, for camera, microphone and speaker, each showing readable names with the current choice marked. She wonders whether each list needs different logic.

In the Zoom Video SDK for Windows, the three device interfaces have the same shape. The Zoom plugin's Windows API reference, part of a partner-built plugin in anthropics/knowledge-work-plugins, shows that `IZoomVideoSDKCameraDevice`, `IZoomVideoSDKMicDevice` and `IZoomVideoSDKSpeakerDevice` each expose three methods. `getDeviceId()` and `getDeviceName()` both return `const zchar_t*`, and `isSelectedDevice()` returns `bool`.

Keiko can therefore fill each dropdown the same way: show `getDeviceName()`, keep `getDeviceId()` alongside it, and highlight the entry where `isSelectedDevice()` is true. The lists themselves come from `getCameraList()` on the video helper and from `getMicList()` and `getSpeakerList()` on the audio helper.